Someone checking which privacy information applies to them should first sort their plan into consumer or commercial. An account on Claude Free, Pro or Max is on a consumer product, even while it is running Claude Code, and Anthropic documents privacy for those plans on its own. The Anthropic API falls on the commercial side. So does an organization's Team or Enterprise plan, which Anthropic calls Claude for Work.